A chief information officer at a state transportation department has been waiting for Anthropic's government offering to leave its trial stage before raising it with her leadership. She wants to know whether it has, and whether state agencies are included or only federal ones.

On September 30, 2026, Anthropic announced that Claude for Government was generally available to both federal and state agencies. The platform, which delivers Claude's coding and agentic work capabilities through a FedRAMP High authorized environment, had been in public beta since July. Her department falls within the announced audience as a state agency, and the general availability announcement marked the end of the beta stage she had been watching.